The financial-statements skill in Anthropic's finance plugin gives Claude six steps for every material variance, that is, every variance large enough to require investigation:

1. Quantify it in dollars and percent.
2. Identify it as favorable or unfavorable.
3. Decompose it into drivers, such as volume, price or timing.
4. Explain the business reason in a narrative.
5. Assess whether it is temporary or a trend change.
6. Note any actions required, such as further investigation, a forecast update or a process change.